**Combined late result: `status` and text**

A combined late result is one `tool_result` block that holds several outputs accumulated for the same async tool call on the Claude API. It exists because a message carries one result for each call. The block uses the `status` of the newest output and separates texts with a line break:

```json
{
  "type": "tool_result",
  "tool_use_id": "toolu_01",
  "content": "Step 1 done.\nStep 2 done.",
  "status": "running"
}
```

The call's first running result is excluded: never join a late output to it.